An online marketplace wants to stop Claude from issuing refunds. Its developer wrote a block that fires only when the tool's name, category, and group label all match, plus a shortcut approving anything with a familiar name.

Both rules are weak under Inference hooks, the Claude Enterprise-only feature in which an AI security server allows or denies each tool call frame, the request listing Claude's tool calls. A deny rule that needs `tool_name`, `tool_info.type`, and `tool_info.toolset_name` to match together lets the call through when one differs or is missing. It should deny when any one value matches.

The shortcut fails because another tool can share a name or a `tool_info.type`. Only an `origin` with `verified_origin` set to `true` confirms the server's address. In Python, with `info` as the `tool_info` object:

```python
confirmed = (
    info.get("origin") == "https://mcp.crm.example.com"
    and info.get("verified_origin") is True
)
```